A developer writing a delivery route planner in Go has been adding "work through the stops first, then give the final order" to every prompt, and then cutting the scratch work out of the reply with string matching. The Claude API has a built-in way to separate the two, called thinking: Claude's internal reasoning, returned apart from the answer.

In the Anthropic Go SDK, thinking is enabled through the `Thinking` field of `anthropic.MessageNewParams`. The response content then holds one or more `ThinkingBlock` items ahead of the final `TextBlock`, so the planner can pick out the answer by block type.

```go
adaptive := anthropic.ThinkingConfigAdaptiveParam{Display: anthropic.ThinkingConfigAdaptiveDisplaySummarized}
params := anthropic.MessageNewParams{
    Model:     "claude-opus-5-6",
    MaxTokens: 16000,
    Thinking:  anthropic.ThinkingConfigParamUnion{OfAdaptive: &adaptive},
    Messages: []anthropic.MessageParam{
        anthropic.NewUserMessage(anthropic.NewTextBlock("Order these six stops.")),
    },
}
```

This example uses adaptive mode, where Claude chooses how much to think. On Claude Opus 5.6 thinking is always on, and the `Display` setting makes its summarized text visible.